A Console Admin API key, the organization-owned secret for managing a Claude Console organization, can also read the IP allowlist. It does so through Admin API endpoints that are in beta. This read access comes in addition to the key's other uses, such as managing workspaces and reporting token usage and cost.